**Claude Opus 5 from Go: what are the out-of-the-box thinking and effort settings, and is thinking forced?**

By default Claude Opus 5 thinks. If your Anthropic Go SDK request leaves `Thinking` unset, the model runs adaptive thinking, meaning it judges when and how much to reason; sending the adaptive union explicitly is equivalent. Its default effort is `high`.

Thinking isn't forced on this model. You can switch it off:

```go
Thinking: anthropic.ThinkingConfigParamUnion{OfDisabled: &anthropic.ThinkingConfigDisabledParam{}},
```

One limit applies: Claude Opus 5 accepts that setting only when effort is `high` or lower. Since the default is `high`, the line above works if you haven't raised effort. Combine it with `xhigh` or `max` and the API responds with a 400.